SWA (Idira Secure Workload Access) identifies spiffe-helper itself in the file-based setup for the Claude API, where spiffe-helper writes the JWT-SVID identity token to a file. The values you put into the node group's SPIFFE ID template therefore describe the place spiffe-helper runs. In Kubernetes, use your pod's namespace and Kubernetes service account. Once the workload's environment variables are set, you can check the token's claims to confirm the ID.